A craft brewery tracks fermentation batches with tools hosted on a remote MCP server. To let staff ask questions in chat, the developer began writing a relay that opens a connection to that server and carries each tool call back and forth.

The MCP connector, a beta feature of the Claude API, does this job. It lets Claude call tools on a remote MCP server directly from the Messages API, and Anthropic makes the MCP connection server-side. In Python the request needs the beta flag and two parameters that are required together, `mcp_servers` for the connection and an `mcp_toolset` entry in `tools` that refers to it by name:

```python
client.beta.messages.create(
    model="claude-opus-5-6", max_tokens=1024,
    betas=["mcp-client-2025-11-20"],
    mcp_servers=[{"type": "url", "url": "https://example/sse", "name": "batches"}],
    tools=[{"type": "mcp_toolset", "mcp_server_name": "batches"}],
    messages=[{"role": "user", "content": "Which batches are ready to keg?"}],
)
```

The developer should confirm that the connector is available on the platform in use.